**Flashcards: name the Claude Platform feature for the job**

Cover each answer and recall the feature, its identifier and its date.

**Card 1.** *A prompt is moving to Claude Fable 5, and you want its measured size in tokens.*
At the model's June 9, 2026 launch, the method was the token counting API with `model: "claude-fable-5"`. That measured the prompt under the tokenizer introduced with Claude Opus 4.7, which Claude Fable 5 used.

**Card 2.** *Claude Managed Agents sessions must start on a timetable, and you would rather not run a scheduler.*
Scheduled deployments, added June 9, 2026, ran sessions on a cron schedule.

**Card 3.** *A webhook handler receives a `session.thread_*` event and must find the multiagent thread that caused it.*
The `session_thread_id` field, included in those events from June 9, 2026, identified that thread.

**Card 4.** *An SDK inside a Managed Agents sandbox looks for its secret in an environment variable.*
Vaults began supporting environment variable credentials on June 9, 2026. They securely injected secrets into the agent's sandbox for CLIs, SDKs and other services that authenticate that way.

**Card 5.** *You want Claude to know how long each code execution cell may run.*
Version `code_execution_20260521` of the code execution tool, supported from June 11, 2026 with no beta header, disclosed the 90-second per-cell limit in the tool description so that Claude could budget long-running cells.

```json
{"type": "code_execution_20260521"}
```